**I ran `unset ANTHROPIC_API_KEY` for a Claude Admin API sign-in. Did I just lose my key in every terminal? How do I put things back?**

Your other terminals kept their variables. The `unset ANTHROPIC_API_KEY` and `export ANTHROPIC_AUTH_TOKEN` commands changed the environment only in the shell where you ran them.

Closing that shell undoes both. To keep working in it, remove the token and then set `ANTHROPIC_API_KEY` again if you use one:

```bash
unset ANTHROPIC_AUTH_TOKEN
```

The `ant` CLI's active profile is a separate matter. The `ant auth login` step made the admin profile active for your other shells too, so switch back to your earlier profile, for example with `ant profile activate default`. If you have no other profile, run `ant auth logout --all`.